Access to the Claude Compliance API is revoked at once when an administrator deletes a key: the first request sent afterward no longer has access, and there is no window in which the old secret keeps working. That rule covers both Console Admin API keys (`sk-ant-admin01-...`) and Compliance Access Keys (`sk-ant-api01-...`). Time alone does not retire a Compliance Access Key, so one that is no longer needed has to be deleted by someone.